Fatima's company keeps its mobile app, web front end and shared code together in one repository, and she needs a top-level overview that tells Claude what each part is and how the parts relate.

The Monorepo Root template in the claude-md-improver skill, from the claude-md-management plugin in Anthropic's claude-plugins-official repository, fits a CLAUDE.md (a project memory file for Claude) at the root of such a multi-package repository. After the monorepo name and description come a Packages table with package, description and path columns, a Commands table, and a Cross-Package Patterns section:

```markdown
# <Monorepo Name>

<Description>

## Packages

| Package | Description | Path |
|---|---|---|
| `<name>` | <purpose> | `<path>` |

## Commands

| Command | Description |
|---|---|
| `<command>` | <description> |

## Cross-Package Patterns

- <shared pattern>
- <generation/sync pattern>
```

Fatima gives each package one table row. Patterns that packages share, and any generation or sync patterns between them, go under Cross-Package Patterns.